More depth on a single area of a design comes from asking for a focus, for instance "Just look at the navigation". More relevant comments come from stating the context, as in "This is a checkout flow for a B2B SaaS". Naming the design stage matters too, as an early exploration and a final polish are given different feedback. These are the three tips that close the design-critique skill in the Design plugin of Anthropic's anthropics/knowledge-work-plugins repository.